`session_id` and `api_key_id` are filters on `client.beta.memory_stores.memory_versions.list` in the Python SDK for Claude Managed Agents memory stores (public beta). They narrow the listing of memory versions, the immutable snapshots of each change, by session or by API key, which is how you audit where edits came from.

```python
for v in client.beta.memory_stores.memory_versions.list(store.id, session_id=session_id):
    print(f"{v.id}: {v.operation}")
```

Each version also holds a `created_by` actor object, with `type` equal to `session_actor`, `api_actor` or `user_actor`.